**When a `repo/` classifier is eligible to run**

A `repo/` classifier is a custom Claude Approvals classifier, such as `repo/change_risk` for the folder `.claude/classifiers/change_risk/`. It runs on a pull request only if a matching rule names it in one of four places: the rule's `if`, an override's `if`, a `reuse` condition, or `advisory`. On a pull request from a fork, `repo/` classifiers don't start before a maintainer vouches for the commit. Claude Approvals is in public beta for Team and Enterprise plans.

```yaml
override:
  - { if: "repo/change_risk = low", verdict: { claude: comments, seats: 1 } }
```